The concurrent-change `409` in Claude API organization webhooks (beta) means that another request changed your organization's endpoints at the same time as yours. The fix is to retry the request. Keep it distinct from the other `409` under `/v1/organizations/webhooks`, which is returned when a request would make two enabled endpoints share a URL and which concerns the addresses of the endpoints, not the timing of requests.